**First time connecting Claude Code to Amazon Bedrock, and I'm a bit lost. Is there a guided setup, or must I configure it all by hand?**

There is an interactive setup wizard. Start Claude Code from your terminal:

```bash
claude
```

When the login prompt appears, select **3rd-party platform**, and the wizard launches. This route is available for two providers: Amazon Bedrock and Google Vertex AI, which is now called Google Cloud's Agent Platform. The wizard is an additional path alongside each provider's written setup instructions. For other options such as Microsoft Foundry or Claude Platform on AWS, follow that option's setup instructions.